The Frontend Design plugin for Claude intentionally avoids certain common design patterns. Its marketplace listing names three examples: generic system fonts, predictable purple gradients, and cookie-cutter components. The avoidance is described as deliberate, and it fits the listing's broader claim that the plugin produces frontend interfaces that stand out from generic AI-generated designs.